**Q: I'm totally new to the Zoom Meeting SDK on Windows. Which sample should I open first? Eventually I'd like to grab the audio and video streams, and maybe feed in my own video too.**

Start with SkeletonDemo. The Windows Meeting SDK skill in the partner-built Zoom plugin lists it as the minimal join-meeting example and the place to begin. For raw data, it lists five more examples. GetVideoRawData subscribes to raw video streams, and GetAudioRawData subscribes to raw audio streams. In the other direction, SendVideoRawData sends custom video as a virtual camera, and SendAudioRawData sends custom audio as a virtual mic. GetShareRawData captures screen share content.